Access Transparency on Claude Platform records human access to your content by Anthropic personnel from the time it is enabled for your organization or workspace. Up to 2 hours might pass between enabling it and your content being covered. Content already inside the retention window at that point might generate events when accessed, but Anthropic does not guarantee coverage for anything written earlier. Treat the enablement date as the start of reliable coverage.